**Q: Which Claude model was a chat using? My export script crashed because `model` was null on one of them.**

Read the top-level `model` field in the response of the Get chat messages endpoint of Anthropic's Compliance API (`GET /v1/compliance/apps/chats/{claude_chat_id}/messages`). It names the model selected for the chat, for example `claude-opus-5`. It sits at the chat level next to `id` and `name`, outside the `chat_messages` array.

The null you hit is a valid value. The field is a string or null, and it may be null for legacy chats that never had a model recorded. In Python, with the parsed JSON response in `chat`, supply your own placeholder:

```python
model = chat["model"] or "not recorded"
```